**`enableFileCheckpointing` / `enable_file_checkpointing` (Claude Agent SDK)**

`enableFileCheckpointing` is the TypeScript option that turns on file checkpointing in the Claude Agent SDK. Python's `ClaudeAgentOptions` exposes it as `enable_file_checkpointing`. File checkpointing is the feature that makes the agent's file edits rewindable. As with the other fields of the options object, setting it is optional, and it is passed in when the session starts.